`ProspectorCompany` is Common Room's object type for companies not yet in Common Room, and the Common Room plugin's prospect skill has Claude query it to look up new domains in List Mode, where a seller supplies the list. The filter is `groupWebsite` `eq` the domain, which is an exact match. The skill warns that `like` returns unrelated companies. These fields are requested in the query:

```
description
employees
revenueRange
subIndustry
technologies
location
primaryWebsite
```